After an acquisition closes, a legal team needs a phased plan for the remaining work, organized around Day 1, Day 30, Day 90 and Day 180. In Anthropic's claude-for-legal repository, that plan is created by loading deal context, reading the deal documents and then generating the workplan. This sequence is Mode 1 of the corporate-legal plugin's integration-management skill, a post-closing M&A integration tracker, and it starts with the `--init` flag:

```
/corporate-legal:integration-management --init [--deal [code]]
```